Short on space in her home directory, a researcher named Ingrid wants Claude Code's plugin files on another volume. After redirecting them, she notices two folders still sitting in the old location and wonders whether the move half failed.

Claude Code keeps plugin files and state records under a plugins root, which is `~/.claude/plugins` unless the `CLAUDE_CODE_PLUGIN_CACHE_DIR` environment variable is set. Paths such as `cache/`, `data/`, `marketplaces/`, and `installed_plugins.json` are relative to that root, so they follow the variable.

Two folders don't follow it and stay under `~/.claude/plugins`. The `synced/` folder holds the plugins synced from her claude.ai account. The `.trash/` folder holds plugins that the claude.ai sync removed, such as after she turns one off on claude.ai or stops syncing. Finding those two in the original location is expected.